**Q: Is there a way in Anthropic's claude-for-legal repo to get Claude to draft a response that fights a DMCA takedown?**

Yes. The ip-legal plugin in claude-for-legal has a takedown skill, and its counter mode drafts a DMCA counter-notice under 17 U.S.C. §512(g)(3). You invoke it like this:

```
/ip-legal:takedown --counter
```

Claude first confirms the predicate, meaning the conditions that make a counter-notice appropriate. Next it drafts the notice according to §512(g)(3). Then it runs a "loud gate", a prominent warning and confirmation step, before delivery. The skill only drafts: the result is for attorney review, and the user submits it through the service provider's designated channel.